**Q: Claude hands my MCP App its style variables anyway, so writing fallback values in `var()` is just clutter, right?**

Keep the fallbacks. Claude's host style variables, such as `--font-sans` and `--color-text-primary`, are CSS custom properties that arrive in the `hostContext` object during the `connect()` handshake and are then written onto `:root`. When the widget is rendered outside a host, nothing supplies them, and the fallback is what keeps it readable. Put the fallback after the comma in each `var()`:

```css
body {
  font-family: var(--font-sans, system-ui, sans-serif);
  color: var(--color-text-primary, light-dark(#141413, #faf9f5));
}
```

Inside Claude, the host's values apply once they are on `:root`. With no host present, the widget uses the system font and the text colors given in the fallback.